A board-game publisher wants one button that pulls down the rulebook drafts and card lists from a Claude agent's run. The first attempt fetches everything it sees and stops at a 400 error.

For a Claude Managed Agents session, the Anthropic Go SDK splits the job across two namespaces. Enumeration is on the beta side: `client.Beta.Files.ListAutoPaging` walks the files scoped to the session. Fetching is on `client.Files`, with no `Beta` in the path. Each listed file has a `Downloadable` field, and a download of a file where it is false fails with a 400, so the loop passes over those.

```go
files := client.Beta.Files.ListAutoPaging(ctx, anthropic.BetaFileListParams{
    ScopeID: anthropic.String(session.ID),
    Betas:   []anthropic.AnthropicBeta{anthropic.AnthropicBetaManagedAgents2026_04_01},
})
for files.Next() {
    f := files.Current()
    if !f.Downloadable {
        continue
    }
    resp, err := client.Files.Download(ctx, f.ID, anthropic.FileDownloadParams{})
    if err != nil {
        panic(err)
    }
    // read resp.Body here
    resp.Body.Close()
}
if err := files.Err(); err != nil {
    panic(err)
}
```